**Using AWS credentials to pause a Managed Agents deployment**

An AWS access key ID, secret access key and session token, together with a region and a workspace ID, are the values that go into the curl request that pauses a deployment on Claude Platform on AWS. The `--aws-sigv4` and `--user` options produce the SigV4 signature, and the session token is sent as `x-amz-security-token`.

```bash
curl https://aws-external-anthropic.$AWS_REGION.api.aws/v1/deployments/$DEPLOYMENT_ID/pause \
    -X POST \
    -H 'anthropic-version: 2026-10-21' \
    -H 'anthropic-beta: managed-agents-2026-04-01' \
    --aws-sigv4 "aws:amz:$AWS_REGION:aws-external-anthropic" \
    --user "$AWS_ACCESS_KEY_ID:$AWS_SECRET_ACCESS_KEY" \
    -H "x-amz-security-token: $AWS_SESSION_TOKEN" \
    -H "anthropic-workspace-id: $ANTHROPIC_AWS_WORKSPACE_ID"
```

This is the AWS form of Pause Deployment in the Managed Agents beta.